**Q: How does the Zoom plugin's React chat example choose between messaging one person and messaging the whole session?**

It looks at whether a receiver is selected. In the `Chat` component for the Zoom Video SDK for Web (partner-built Zoom plugin, anthropics/knowledge-work-plugins), `sendMessage` first returns early in two cases: the trimmed input is empty, or the privilege is `ChatPrivilege.NoOne`, meaning chat is disabled. Past those checks, a selected receiver leads to `chatClient.send`, and no selection leads to `chatClient.sendToAll`. The input is cleared only after a successful send, while a failure is logged.

```typescript
const sendMessage = async () => {
  if (!inputValue.trim()) return;
  if (privilege === ChatPrivilege.NoOne) return;

  try {
    if (selectedReceiver) {
      await chatClient.send(inputValue, selectedReceiver);
    } else {
      await chatClient.sendToAll(inputValue);
    }
    setInputValue('');
  } catch (error) {
    console.error('Send failed:', error);
  }
};
```